Access Transparency, when it's on for the workspace without Enterprise Frontier Safeguards (EFS) or for a platform's whole organization, puts requests from non-EFS customers at risk. Those customers have a user profile that isn't marked as eligible and isn't approved, so Anthropic can refuse their Claude requests. The platform should raise this with its Anthropic account team and ask how to serve these customers before it sends any of their requests.